**Why two scheduled tasks can't share a name**

Each scheduled task in Claude Code Desktop has its own folder on disk, and that folder's name is derived from what the user typed for the task, turned into lowercase kebab-case (lowercase words with hyphens between them). Two tasks with one name would map to one folder name, so uniqueness across all of the user's tasks is required. The value in question is the one entered in the **Name** field.